A language school's developer holds a setup token from an administrator, needed to repoint the chart-based install that links Claude to the class roster. Which object name and key does the cluster expect?

On a Helm install of a Claude Enterprise MCP tunnel whose certificate authority (CA) was created by setup, the token goes in a Secret called `tunnel-setup`, under the key `setup-token`. An Owner provides the token for the correct tunnel. These commands delete any existing Secret of that name, then create it from the token pasted at the prompt:

```bash
kubectl -n mcp-tunnel delete secret tunnel-setup --ignore-not-found
(
  printf 'Setup token: '; read -rs TOKEN; echo
  [ -n "$TOKEN" ] && printf %s "$TOKEN" |
    kubectl -n mcp-tunnel create secret generic tunnel-setup \
      --from-file=setup-token=/dev/stdin
)
```

Success looks like `secret/tunnel-setup created`. With another install name, that name replaces `mcp-tunnel`. For a research preview tunnel, this correction step applies only on release 3.0.0 or later.